`VectorDB.load_data(dataset)` is the Python method that fills the vector database in the Claude Cookbook's Contextual Retrieval guide (September 2024). It returns immediately if embeddings and metadata are already in memory. Otherwise it loads `./data/{name}/vector_db.pkl` when that file exists, where `name` is the database's name. Only when neither applies does it embed every chunk and save the result to disk, so the embedding cost is paid once.

```python
if self.embeddings and self.metadata:
    print("Vector database is already loaded. Skipping data loading.")
    return
if os.path.exists(self.db_path):
    print("Loading vector database from disk.")
    self.load_db()
    return
```